A checklist for leaving an existing Anthropic organization for Claude Models on Google Cloud (Anthropic managed) should cover what won't follow you. Anything stored as a file, skill, batch, or Claude Managed Agents resource stays where it is, in the old organization. Workspaces and Claude Console settings don't transfer and need to be set up again. API keys don't transfer either, and you don't create replacements for them. Access comes from IAM roles that you grant on the project.